Tasting notes at an online wine shop live in a database under record numbers, with no public web address. The developer wants each pairing suggestion labelled with the bottle it came from, and has been matching answer text against the database to guess.

Search result citations on the Claude Messages API remove the guessing. Each note goes in as a `search_result` block with citations enabled, and its `source` can be any stable string, including an internal identifier such as `kb://wine-0481`. A citation of type `search_result_location` returns two identifying fields copied from the original search result:

- `source`, a string, is the source you provided, so it works as a lookup key.
- `title`, a string or null, is the title you provided, so it works as a label.

Because `title` can be null in a citation, the display code should handle that case, for example by showing `source` in its place.